The plan a developer signs in with decides how their subscription-based Claude Code usage can be measured, since the Claude Code Analytics API doesn't return it. On Pro or Max, the choice among the three tracking options narrows to OpenTelemetry export, which works on any plan. Team adds the Analytics dashboard in claude.ai. Enterprise has both of those plus a third option that no other plan gets, the Claude Enterprise Analytics API, which uses an Analytics API key instead of an Admin API key.